A project manager at a car-wash franchise must plan the week for a developer adding card payments. She wants to know what the developer gets back after asking the assistant for help: a pointer to some documents, or support through the whole build.

The marketplace listing for the SumUp plugin for Claude describes three things that follow a request for a SumUp integration. First, the plugin identifies the right integration path. Next, it walks the developer through the implementation end-to-end. It also provides endpoint specifications with retry and error handling, so the API details come with guidance on repeated attempts and failures. According to the listing, a request such as "Add SumUp payment processing to my Node.js backend" sets this in motion.